Gareth runs operations for an online lunch-ordering service that is busiest around midday and quiet late at night. His team has built a daily job in which Claude reviews production errors and proposes code fixes, and the last open question is what time of day it should run.

The job is an automated debugging workflow, a GitHub Action that runs automatically every day, fetches CloudWatch logs from the last 24 hours with the AWS CLI, and delegates debugging to Claude. When setting up such a workflow, consider running it during off-peak hours. This is a suggestion and not a requirement. For Gareth, off-peak means the quiet late-night stretch instead of the lunch rush. The run ends by committing Claude's fixes and opening a pull request, which his developers can verify before merging.